**What an `unsupported` value of `hipaa` means**

A Messages API request can fail with status 400, code `thread_unsupported_request`, and `hipaa` listed in `error.details.unsupported`. That value says the organization has HIPAA readiness enabled. The feature being refused is message threads (beta), the `/v1/messages` requests with `thread`, whose HIPAA status on Claude Platform is "Not eligible." Sending the full conversation without `thread` is the way to proceed.